Two product teams at a travel company organize their tickets in different systems. Ingrid, who heads product for both, wants one Claude setup that can follow either team's work and asks which ticketing tools are supported out of the box.

Anthropic's product-management plugin, in the knowledge-work-plugins repository, includes five MCP connections (links from Claude to outside tools) in its project tracker category: Linear, Asana, monday.com, ClickUp, and Atlassian. It is the category with the most named tools.

The README assigns these connections three uses: roadmap integration, ticket context, and status tracking. If one of Ingrid's teams works in Linear and the other in Asana, both are on the included list. Should either team use a tracker outside those five, the plugin's CONNECTORS.md file lists alternative tools, and without a connection the user provides context manually.